A marketing coordinator at a small furniture store has eight rows in her content calendar and wonders exactly what gets sent to HubSpot for them. The social-content-engine skill in Anthropic's Small Business plugin makes one call per calendar row, so eight calls like this:

```
POST /marketing/v3/social/posts
{
  "campaignId": "<campaign_id>",
  "channelId":  "<hubspot_channel_id>",
  "content": {
    "body": "<approved caption text>"
  },
  "scheduledAt": "2026-06-03T10:00:00Z",
  "attachments": [
    {
      "url": "<canva_export_png_url>"
    }
  ],
  "status": "SCHEDULED"
}
```

`campaignId` is the UUID from campaign creation, and `channelId` identifies the connected social account. `content.body` holds the caption, at most 2,000 characters. `scheduledAt` is a future time. `attachments[].url` must be a public URL, and a Canva export URL works. `status` is always `"SCHEDULED"` and never `"PUBLISHED"`, which leaves the owner able to cancel or edit. This path requires HubSpot Marketing Hub Professional or higher.